Kenji maintains a tool at a publishing house that sends text to Claude through the API. One afternoon a request comes back without the expected result, and his logs show this message:

```
Output blocked by content filtering policy
```

His first instinct is to search his own code for a bug, then to retry the request a few times.

This is an error message that Anthropic's commercial customers can receive, and it has its own explanation in the Anthropic Privacy Center at privacy.claude.com. The article is "Why am I receiving an 'Output blocked by content filtering policy' error?" It is listed in the Commercial Customers collection, which covers the API, the Console, and the Team and Enterprise plans. Kenji's better next step is to read why the error occurs, then decide what to change based on that explanation.